A single column named "id" in a dental software vendor's admin database holds every identifier tied to employee Claude caps. A new engineer cannot tell which value belongs in which call.

The Claude Enterprise Spend Limits API has two resources, each with its own ID. A spend limit ID, such as `spl_01AbCdEfGhIjKlMnOpQrSt`, names a configured limit. An increase request ID, such as `slir_01AbCdEfGhIjKlMnOpQrSt`, names a member's request for a higher limit. In the Python SDK, `spend_limits.retrieve` and `spend_limits.delete` take the first kind, while `increase_requests.retrieve`, `.approve`, and `.deny` take the second.

```python
client = anthropic.Anthropic()
limits = client.beta.organization.spend_limits

limits.retrieve("spl_01AbCdEfGhIjKlMnOpQrSt")
limits.increase_requests.retrieve("slir_01AbCdEfGhIjKlMnOpQrSt")
```

Two separate columns would remove the guesswork. Retrieval needs an Enterprise Admin API key with `read:spend_limits`; delete, approve, and deny need `write:spend_limits`. Only Claude Enterprise organizations have access.